The "Real world prompting" course in Anthropic's anthropics/courses GitHub repository consists of five lessons. Its table of contents lists them in this order:

1. Prompting recap
2. Medical prompt walkthrough
3. Prompt engineering process
4. Call summarizing prompt walkthrough
5. Customer support bot prompt walkthrough

Three of the five titles end in "prompt walkthrough": the second, fourth and fifth lessons.